**A teammate says `openssl verify` is the gate before we retire the old tunnel CA. What exactly is it testing?**

It confirms that the certificate authority (CA) signed the server certificate, `tls.crt`, stored by your Claude Enterprise MCP tunnel. Any result other than `OK` means you revoke nothing. On Docker Compose, with a CA that setup created, run this in the deployment directory:

```bash
sudo openssl verify -no-CApath -no-CAstore -CAfile data/ca.crt data/tls.crt
```

If you supplied your own CA and key, change to the directory holding the new `ca.crt`, and replace `/path/to/mcp-tunnel` with the deployment directory:

```bash
sudo cat /path/to/mcp-tunnel/data/tls.crt | openssl verify -no-CApath -no-CAstore -CAfile ca.crt
```